A support center manager wants a wall screen showing Zoom meetings as they start and end, and the network team would rather not open a public URL for Zoom to call. The Zoom plugin's guide "Retrieve Meeting Details and Subscribe to Events" (anthropics/knowledge-work-plugins) points this case to Pattern 2, REST API + WebSockets, for server-side low-latency events.

Pattern 2 uses two of the plugin's skills in order: `zoom-rest-api` to retrieve the meeting details, then `zoom-websockets` to receive events over a WebSocket connection. The guide recommends it in four cases: when lower latency than webhooks is required, in security-sensitive industries because there is no exposed endpoint, when bidirectional communication is needed, and for real-time dashboards and live monitoring. The manager's screen is a real-time dashboard, and the absence of an exposed endpoint meets the network team's preference.